"Where do we have to host this?" asks the lead of an astronomy club's stargazing planner. The prompts are written for Claude Opus 5.6, and members want nightly observing guides to finish generating before the clouds roll in.

Fast mode speeds up the writing, with up to 2.5x higher output tokens per second at premium pricing, and for Claude Opus 5.6 the answer is Google Cloud. If the planner makes Messages API calls, either platform works: Claude Models on Google Cloud (Anthropic managed) or Claude Models on Google Cloud (Google managed). Each request sets `speed: "fast"`.

If the planner becomes an agent in Managed Agents, only the Anthropic managed platform offers Claude Opus 5.6 in fast mode, with `speed: "fast"` on the agent's model object. The Claude API and Microsoft Foundry do not list fast mode for Claude Opus 5.6.